A comic-book translation tool should use only vetted helpers, both for single pages and for whole-series batches. Its developer switches off improvised helpers in both places but fills in just one list, and the request is rejected.

Those improvised helpers are inline agents in Claude Managed Agents (beta, header `managed-agents-2026-04-01`): unsaved agents defined when work is handed out. With the `multiagent_20261001` type, which Amazon Bedrock doesn't offer, `inline_agents` exists once under `subagents` (direct delegation) and once under `workflows` (background programs that run many agents). Both start on, and `{"type": "disabled"}` turns one off.

Any setting with inline agents off needs at least one entry in its own `predefined_agents` list. Both lists start empty, so the unfilled one produced the 400 error. The fix is an entry such as `{"type": "self"}` or a saved agent's ID in each. For updates, the server validates the settings as they will stand afterward.